**The three groups in Claude Code's zero-tools message**

The "Agent would be spawned with zero tools" error in Claude Code sorts a subagent's failed `tools` entries by cause:

* **Unrecognized**: the entry matches no tool name, usually a typo such as `Grpe` for `Grep`.
* **Not available to subagents**: the tool is real, but subagents can't use it.
* **Matched no tools in this session**: the entry is valid, but nothing matches it right now. Examples are `mcp__github__*` with no GitHub MCP server connected, and `Agent` for a subagent at the depth limit.